**Q: I have `max_tokens` at 2000 and want a 4000-token thinking budget. Thinking gets counted separately from the answer, doesn't it?**

It doesn't. In the Claude Messages API, thinking tokens count against `max_tokens`, so your numbers won't work. With manual extended thinking (`"type": "enabled"`), `budget_tokens` caps the tokens Claude may spend on internal reasoning, and it has to be at least 1,024 and strictly below `max_tokens`. A bigger budget can allow deeper analysis of complex problems, so if you want 4000, raise the overall limit:

```json
{
  "max_tokens": 8000,
  "thinking": {"type": "enabled", "budget_tokens": 4000}
}
```

Whether a model accepts the `enabled` type at all depends on the model.